Chamelio's connector on the Claude marketplace lets Claude retrieve download links for signed documents. The documents in question are those that come from completed workflows in Chamelio, a platform for in-house legal teams. What Claude obtains is a link that the user can follow to download the signed document.